**I came back to an old RPG Maker game after a long break and can't remember how one of my town maps works. Can Claude give me a tour of just that map?**

Use `/explain-map` from the RPG Maker Helper plugin by oasis-b, a read-only plugin in the Claude marketplace for RPG Maker MV and MZ projects. The command walks through one RPG Maker map and covers its exits, its events and what happens where. Its scope is a single map. For the layout of the whole game, the same plugin has a separate command, `/world-map`, which draws every map and how the maps connect.